A custom tool definition in Claude Managed Agents (beta) is the same object with or without async tools. It consists of `"type": "custom"`, a `name`, a `description` and an `input_schema`, as in this Python dictionary:

```python
{
    "type": "custom",
    "name": "deploy",
    "description": "Deploy a Git branch to staging",
    "input_schema": {
        "type": "object",
        "properties": {
            "branch": {"type": "string", "description": "Branch name"},
        },
        "required": ["branch"],
    },
}
```

Async tools, which let the client message the agent while the tool runs, are turned on later, at the creation of the session for that agent.